**Say my Claude API latency search has four kept changes, one of which costs money, plus one promising "can't tell". Which combinations do I run?**

Four, assuming the changes are compatible and none was sized from logs. A combination in a measured latency search is a set of changes switched on together. Run every change off; the three kept changes that aren't trades; those three plus the trade (the kept change that costs money); and those three plus the "can't tell" change still in play. If two changes can't run together, such as a message thread and something it excludes, place them in alternative combinations and never in one. Each combination runs on every configuration carried forward.